**Two Claude Tag switches that are easy to confuse**

Claude going off even in Slack channels that were approved is the effect of the switch at the top of Claude Tag settings in claude.ai. That makes it the wrong control for an approved-channels setup, where the Claude Tag API (beta, Claude Enterprise plan) sets `enabled` to `true` for chosen channels. To keep those channels on while turning Claude off elsewhere, an Owner goes to the **Slack** page, opens the **General** tab, and uses the switch at its top. Workspaces and channels with their own setting stay on until reset.